Entries in `path_prefixes` are compared as text against the start of a request's path. On a Bundle credential in the Claude Tag API (beta, Claude Enterprise only), `/v1/data` therefore also matches `/v1/data-2`, whereas `/v1/data/` matches what lies under it and excludes `/v1/data` itself. An empty list matches all paths, and sending JSON `null` stores an empty list. The service's own permissions still matter: prefixes are no substitute for them, so restrict the secret at the service as well.